Priya does the books for a family bakery that supplies cafés. Her reminder to a dependable café has grown to four paragraphs, with several ways to pay and a restatement of the payment terms. She suspects it is too much. The invoice-chase skill in Anthropic's Small Business plugin includes a gentle-reminder example for customers with a good payment history, and two of its stated reasons for why the sample email works apply directly. The email has a single call to action, meaning one thing the reader is asked to do, and here that is one payment link. It is also brief: "Short. No lecture, no policy statement." Following that model, Priya would keep one link to pay, cut the paragraph on terms, and leave a note of a few sentences.